**Arca FDA, Trials & PubMed: An Overview**

Arca FDA, Trials & PubMed is a plugin listed in the Claude marketplace at claude.com/marketplace/plugins/arca-life-sciences. Its listing presents it as free biomedical research and regulatory intelligence, and names five kinds of material up front: FDA guidance, warning letters, drug labels, device approvals and scientific literature. Results carry citations to the original sources, so a reader can trace a finding back to the record it came from.

The plugin also goes by a second name, Arca Life Sciences. Under either name it does the same job, which is to search public records of three types: regulatory, clinical and scientific. Using it costs nothing, and it asks for neither an Arca account nor an API key.

Four tools come with the plugin:

- `fetch_source_record`
- `list_datasets`
- `search_medical`
- `search_papers`

The intended users work across the life sciences. The listing names industries (life sciences, pharma and biotech), the work of drug development and medical research, and several professional functions: regulatory affairs, regulatory intelligence, medical affairs and quality assurance. A regulatory affairs specialist looking for FDA guidance and a medical researcher looking for published papers both fall within the audience that Arca Life Sciences describes for itself, and both reach the same public records through the same four tools.